**Types, construction, and concurrency across Anthropic's eight client SDKs**

Anthropic's client SDKs all call the Claude Messages API, yet each is known for different language features. Grouping them by theme makes the differences easier to remember.

*Typing.* The Python SDK, `anthropic` on PyPI (latest `2.25.0`), uses Pydantic models. The Ruby SDK, a RubyGems gem with the same name and the same latest number, `2.25.0`, uses Sorbet types and adds streaming helpers. The Rust SDK, which is in beta and published as `anthropic` on crates.io (latest `0.5.0`), types both its requests and its errors.

*Construction.* Two SDKs rely on the builder pattern. One is Java's `com.anthropic:anthropic-java` (latest `3.27.0`). The other is PHP's `anthropic-ai/sdk` on Packagist (latest `1.25.0`), which pairs builders with value objects. Go takes another route: `github.com/anthropics/anthropic-sdk-go/v2` (latest `2.27.0`) uses functional options.

*Concurrency and cancellation.* Python supplies separate sync and async clients. Java expresses async work with `CompletableFuture`. Rust's client is async. Go's cancellation is context-based.

*Runtime reach.* The TypeScript SDK, `@anthropic-ai/sdk` on npm (latest `1.25.0`), works on Node.js, Deno, and Bun, and in the browser. The C# SDK, `Anthropic` on NuGet (latest `13.25.0`), supports .NET Standard 2.0+ and integrates with `IChatClient`.

Names repeat across registries, so a package is identified by name and registry together. Lowercase `anthropic` means the Python, Ruby, or Rust SDK depending on whether it comes from PyPI, RubyGems, or crates.io, while capitalized `Anthropic` is the NuGet package for C#. The npm and Packagist names differ only by the `@` that starts the TypeScript one.